Canopy's reports dashboard, specified in the build plan in Anthropic's archived repository anthropics/riv2025-long-horizon-coding-agent-demo, holds three kinds of report beyond its burndown and velocity charts. A sprint report lists completed issues, issues not completed and carried over, and issues added or removed during the sprint, with a commitment accuracy percentage. A cumulative flow area chart stacks issues by status category over time and shows bottlenecks visually. Pie charts break issues down by type, priority, assignee and label, and clicking a slice filters the board.